A conference organizer's developer uploads speaker handouts to the Claude API with a limited lifetime. To warn staff before one lapses, he stores each upload time and adds up the seconds in his own code.

That arithmetic is unnecessary. File metadata returned by List Files (`GET /v1/files`) in the beta Files API includes `expires_at`, an RFC 3339 datetime string for the moment the file expires and becomes unavailable for download. For files uploaded with `expires_in_seconds`, it equals the upload time plus that value. It is null when the file does not expire, and the field is optional, so his code needs to handle both null and absence.

```json
{
  "filename": "document.pdf",
  "created_at": "2025-04-15T18:37:24.100435Z",
  "expires_at": "2025-05-15T18:37:24.100435Z"
}
```

He can schedule warnings from `expires_at` directly.